**Where do the reproduction steps come from when the email-agent demo forwards a bug report? Is it regex over the body?**

They come from an AI call rather than pattern matching. The TypeScript handler of the `forward_bugs_to_engineering` action template in anthropics/claude-agent-sdk-demos builds `analysisPrompt` from the email's `from_address`, `subject` and `body_text`, then passes it to `callAgent` on the action's `context`:

```typescript
const analysis = await context.callAgent<string>({
  prompt: analysisPrompt,
  maxTokens: 1000
});
```

The prompt asks for five things: steps to reproduce (if mentioned), expected behavior, actual behavior, the user's environment (browser, OS, version and so on), and any error messages or screenshots mentioned. It requests the analysis in a structured format. The call is typed to return a string and sets `maxTokens` to 1000.